The computer use tool and the browser use tool impose a fixed execution strategy on Claude API applications. When Claude returns several of their member tool calls in one turn, known as a batch action, the application must run them sequentially in the order they appear and stop at the first failure. Each of the two tools defines the exact text to return for calls that were skipped.